**A failing `tool.check` hook**

A `tool.check` hook in a Claude Code mod helps decide whether a tool call may run. When such a hook throws an error or times out, the call receives the decision it would have received without the mod. A mod that should refuse the call in that situation adds a `.catch` handler to the hook, and the handler returns `{ decision: 'deny', reason: 'the reason' }`.